**A site approval that lasts up to 24 hours**

Users of Claude Desktop on third-party (3P) can approve a site in the built-in browser for one session, with a limit of 24 hours. Starting with version 19.28495.1, on-device Code sessions show this option for most sites where the single-page **Allow once** button would otherwise be. One setting changes what is shown: if `mcpPersistentAlwaysAllowEnabled` is `false`, the prompt presents **Allow once**. The session-scoped option is labeled **Allow for this session**.